`not_checked` in `sensitivity_labels.type` means that Anthropic didn't read an upload's Microsoft Purview sensitivity labels, or the read didn't finish. Label reads belong to the file checks beta of Inference hooks for Claude Enterprise, and while Anthropic pauses them, files that can hold a label give this answer. If the AI security server denies it, harmless files are blocked at times, since a read can be skipped, slow, or fail. If it allows it, labeled files pass whenever a read is skipped or fails, and a file can be built to make the read fail.